Two fields of the QuickBooks profit-and-loss summary are safe to read: `netIncome` and `totalIncome`. Three others, `totalExpenses`, `grossProfit` and `grossProfitMargin`, are to be handled as if they had never been set. A skill that needs income, expenses or COGS gets them from the rows of the report, or from `monthlyBreakdown`, which is correct as well. These instructions come from `quickbooks-report-traps.md`, a shared file in Anthropic's Small Business plugin.